**A blank name is not a departure**

Kwame, an administrator at a publishing house, keeps a cleanup script that marks anyone with a blank name in the Claude spending report as having left. It has just flagged an editor who is sitting two desks away.

The report comes from List Effective Spend Limits, `GET /v1/organizations/spend_limits/effective` in the Claude API, which supports Claude Enterprise organizations but not Claude Console organizations. For an `actor` of type `user_actor`, meaning a user within the organization, `name` and `email_address` are null when the account is unavailable or has been deleted. `name` is also null when the user has no name set. A null therefore has several possible causes.

The field that settles the question is `deleted`, a boolean that is true only when the underlying account has been deleted. Kwame's script should test `deleted` instead of the missing name.